PHP developers who want to strip all tools from an agent in the Claude Managed Agents beta send the null through extra body parameters on the update request. The `requestOptions` argument holds an `extraBodyParams` array in which `tools` is set to `null`:

```php
requestOptions: ['extraBodyParams' => ['tools' => null]]
```

Removing the agent's system prompt and description from PHP takes the same route, with `system` and `description` as the keys:

```php
requestOptions: ['extraBodyParams' => ['system' => null, 'description' => null]]
```